Installing Claude Code from a Windows Command Prompt that sits in `C:\` or `C:\Windows\System32` can fail because curl has to save `install.cmd` in the current folder and may not be allowed to write there. You'll see `curl: (23) Failure writing output to destination` or `curl: (23) client returned ERROR on write`. This diagnosis holds only when no `Failed to ...` line, such as `Failed to download binary`, follows the curl error. Give curl a writable folder by changing to your home folder, then repeat the install command. The folder change is:

```batch
cd /d "%USERPROFILE%"
```